An editor using a recipe-publishing tool attached last year's ingredient price list to a running agent by mistake. The product needs a "remove attachment" button that takes the file away and leaves the conversation in place.

Claude Managed Agents, a beta API, treats an attached file as a session resource, and a resource can be detached individually. In the Ruby SDK the call is:

```ruby
client.beta.sessions.resources.delete(resource.id, session_id: session.id)
```

The argument layout deserves attention. The resource ID is the positional argument, and the session ID goes in the `session_id:` keyword. The neighboring methods `resources.add` and `resources.list` take the session ID first, so copying their pattern produces the wrong call.

The ID to pass is the resource's own, which starts with `sesrsc_`. It is returned by `client.beta.sessions.resources.add`, and file entries in `client.beta.sessions.resources.list(session.id).data` show it too.